**Q: Can we flip production to Claude Sonnet 5.6 first and clean up our history edits afterward? Nothing fails today.**

Reverse the order and make conversations append-only before you switch. Success today tells you little. Claude Sonnet 5.6 is subject to a prefix check: when a thinking block is sent back, the Messages API confirms that the system prompt, tools and earlier messages before it are unchanged, and by default it returns a 400 error if they aren't.

Claude Sonnet 5, Sonnet 4.6, Sonnet 4.5, Sonnet 4 and Haiku 4.5 don't run that check at all. Claude Sonnet 5.5 and Claude Haiku 5.5 might accept the very request that Sonnet 5.6 rejects. Code that edits earlier turns can therefore work on your current model and fail after the switch.